**Must the handler answer with exactly 200? I'd prefer 204, and I'm unsure what a correct handler does before responding.**

A 204 is fine, since any `2xx` acknowledges a Claude Managed Agents webhook (beta). Every other response counts against the endpoint. A `3xx` disables it immediately, because redirects are never followed, while other failures are retried.

Before responding, parse the body, switch on `data.type`, and fetch the resource by its ID, because the event doesn't contain the full object. In the Python SDK, with `event` as the parsed webhook event, `client` as an `anthropic.Anthropic()` instance and `notify_user` as your own function, the handler ends like this:

```python
if event.data.type == "session.status_idled":
    session = client.beta.sessions.retrieve(event.data.id)
    notify_user(session)
return "", 204
```